**I'm new to the import page in Claude Desktop. Can it bring over the skills and local MCP servers I had in the third-party app?**

Claude Desktop v2.31226.0 (2026-10-08) added both to Settings > Import, where importing this computer's third-party history is on. The two were handled differently.

Skills saved in Claude (third-party) uploaded to your own skills automatically, with no confirmation step for you. Local MCP servers needed your approval: each could be added and started only after you confirmed the command and settings it runs with.

A later release added an exception, and Settings > Import stopped offering the third-party app's local MCP servers for organizations under the HIPAA restriction.